After you archive a leaked research preview MCP tunnel in claude.ai, the old tunnel is gone permanently, and setting up a new one has a prerequisite. Recall whether the tunnel's page displayed a banner. If there was none, your message to your Anthropic account team about the leak should include one more request, which is access to MCP tunnels.